**A README in the skills folder, and an empty skills folder**

Two layouts behave differently when a Claude API agent pulls in a whole `skills/` directory with a wildcard. If a README sits among the skill directories, it's ignored and the skills are all referenced. If the wildcard finds nothing, you get an error, and the same goes for an ordinary path with no match. The wildcard entry, written as `- ../skills/*` under `skills` in the agent's frontmatter, is a glob, which `ant apply` supports as a form of path. That command ships in the `ant` CLI from version 1.30.0.